**What goes inside a tool file for `ant apply`?**

*New here. I want my reviewer agent to have a custom tool that looks up CI status. What should the file look like?*

It holds the tool definition itself. `ant apply`, the `ant` CLI command that creates Claude API resources from files, inserts the file's contents into the agent's `tools` list. Save this as `agents/tools/get_ci_status.json`:

```json
{
  "type": "custom",
  "name": "get_ci_status",
  "description": "Get the CI status of a pull request",
  "input_schema": {
    "type": "object",
    "properties": {
      "pull_request": {
        "type": "integer",
        "description": "Pull request number"
      }
    },
    "required": ["pull_request"]
  }
}
```

Then add `./tools/*.json` as an entry under `tools` in `agents/reviewer.md`. The schema declares one required integer input, `pull_request`.